A math tutoring site has a side panel meant to show how the model approached a problem. Running on Claude Sonnet 5.6 through the Messages API, the panel stays blank, although the developer's logs show `thinking` blocks in the replies.

That is the default behavior. Unless told otherwise, Claude Sonnet 5.6 returns each `thinking` block with a signature and no text. Two kinds of content are hidden as a result: the model's reasoning, and the progress updates that it writes between tool calls.

To fill the panel, the developer sets `display` in the thinking configuration. The value `"summarized"` returns summaries of the reasoning together with the progress updates, which fits a tutoring view. The alternative, `"updates"`, returns only a summary of each progress update and needs the `thinking-display-updates-2026-08-18` beta header.